**Removing `cli_path` or `pathToClaudeCodeExecutable`**

`cli_path` (in the Python Claude Agent SDK's `ClaudeAgentOptions`) and `pathToClaudeCodeExecutable` (in the TypeScript Claude Agent SDK) set a custom location for the Claude Code CLI. If that location causes a launch failure and you don't need a custom path, delete the option. The SDK then finds a CLI by itself and prefers the copy bundled with it.

```python
# Custom path
options = ClaudeAgentOptions(cli_path="/your/configured/path")

# Option removed: the SDK finds a CLI, preferring its bundled copy
options = ClaudeAgentOptions()
```